**The anatomy of an agent record in `anthropic_beta_agents`**

When the Anthropic Terraform provider reads Claude Managed Agents agents through its `anthropic_beta_agents` data source, every element of the `items` list carries fifteen read-only attributes. They can be studied in four groups.

The first group identifies and describes the agent: `id`, `name`, `description` and `metadata`, the last being a Map of String.

The second group holds its configuration: `system`, `model`, `tools`, `skills` and `mcp_servers`. Each `mcp_servers` entry nests a `url` attribute, which in turn contains two strings, the server's `name` and its `url`. The schema marks that inner `url` string as Sensitive.

The third group concerns how the agent runs. `execution_identity` is the execution principal for runs of the agent. The attribute is always present, and when runs carry no customer-named principal its value is `{"type": "service_account"}`. Its neighbor `multiagent`, the multiagent orchestration configuration, behaves differently: it is null for a single-threaded agent. It has two nested attributes, `coordinator` and `multiagent_20261001`.

The fourth group records history. `created_at` and `updated_at` are timestamps in RFC 3339 format, and `archived_at` tells when the agent was archived. The Number `version` is the agent's current version. Numbering begins at 1, and the value increments when the agent is modified.

A configuration reaches these attributes by iterating over `items`:

```terraform
data "anthropic_beta_agents" "all" {}

output "agent_versions" {
  value = { for a in data.anthropic_beta_agents.all.items : a.id => a.version }
}
```